Could a university library simply allowlist Anthropic's IP addresses so Claude can query its room-booking system? The developer building a scheduling assistant proposed exactly that, since the bookings are exposed through a Model Context Protocol (MCP) server on the campus network. Central IT said no: that segment accepts no traffic arriving from outside vendors.

Being unable to permit inbound traffic from Anthropic's IP addresses is a direct reason to use MCP tunnels. An MCP tunnel gives Claude a path to a private MCP server through connections that start within the campus network, so the firewall needs no inbound rules at all.

The assistant is an app built with the Messages API, which places it on Claude Platform. MCP tunnels there are in research preview, so the developer's next step is to request access. Library staff who work in claude.ai would instead need Claude Enterprise access from the Anthropic account team.